The warm-up ran and was billed, but every real Claude API request still misses the cache. Two checks cover the known mistakes in `max_tokens: 0` pre-warming. Look at where the cached prefix ends: if it includes the throwaway user message, the entry is keyed to text that follow-up requests don't share, and the `cache_control` breakpoint is misplaced. Then compare settings between the warm-up and live calls. Some are rendered into the prompt itself, so a mismatch can produce an entry that is never hit; these are the thinking configuration and `output_config.effort`.